Abstractors who once hunted through medical records for registry answers now validate suggested findings, and accuracy improved, according to Anthropic's case study. The change came from splitting the job in two. Gathering relevant information from unstructured clinical notes and structured data went to Claude Haiku 3.5 and Claude Sonnet 4. Claude Sonnet then scored, ranked and synthesized that evidence into proposed answers to registry questions. This design is the two-phase extraction pipeline that Carta Healthcare implemented.